Dynamic workflows in Claude Managed Agents (beta) give an agent the ability to start workflow runs, in which other agents handle pieces of a job. Enabling the feature supplies only the ability, so the agent's system prompt should always carry a line about when to use it. A contract-review agent can use this prompt:

```text
You review contracts. When you're asked to review more than a few contracts, start a workflow run that reads them in parallel and combines the findings. Review one or two contracts yourself, without a run.
```